**Worked example: reading a `BetaDream` response from the Claude Dreams API**

The Claude API's Get a Dream endpoint, `GET /v1/dreams/{dream_id}`, answers with a `BetaDream` object. It describes a dream, the asynchronous job that reads a memory store plus past sessions and writes that store out again in reorganized form. Here is the example 200 response, filled with placeholder values:

```json
{
  "id": "id",
  "archived_at": "2019-12-27T18:11:19.117Z",
  "created_at": "2019-12-27T18:11:19.117Z",
  "ended_at": "2019-12-27T18:11:19.117Z",
  "error": {"message": "message", "type": "type"},
  "inputs": [{"memory_store_id": "x", "type": "memory_store"}],
  "instructions": "instructions",
  "model": {"id": "x", "speed": "standard"},
  "output_behavior": {"type": "create_new"},
  "outputs": [{"memory_store_id": "memory_store_id", "type": "memory_store"}],
  "session_id": "session_id",
  "status": "pending",
  "type": "dream",
  "usage": {
    "cache_creation_input_tokens": 0,
    "cache_read_input_tokens": 0,
    "input_tokens": 0,
    "output_tokens": 0
  }
}
```

Start with identity and state. The `id` names the job, `type` is `"dream"`, and `status` reads `"pending"` here. Three timestamps follow: `created_at`, `ended_at` and `archived_at`. The `error` object carries a `message` and a `type`.

Next come the memory stores. Both `inputs` and `outputs` are arrays, and each entry shown has `type` set to `"memory_store"` alongside a `memory_store_id`. The `output_behavior` field is an object, in this case `{"type": "create_new"}`.

The `model` object holds an `id` and a `speed`, and the response also includes `instructions` and `session_id`.

Finally, `usage` splits token consumption into four counters: `input_tokens`, `output_tokens`, `cache_creation_input_tokens` and `cache_read_input_tokens`.

Since the Dreams API is in research preview, this shape is volatile and may change without the deprecation period that stable endpoints get.